**Model provider requirement for Claude Code artifacts**

Claude Code artifacts are live, interactive web pages that Claude Code publishes from a session to a private URL on claude.ai. They require the Anthropic API as the model provider. Artifacts are not available on Amazon Bedrock, Google Cloud's Agent Platform, or Microsoft Foundry. When this condition isn't met, Claude writes a local HTML file or says it cannot publish.